**The October 2026 pre-1.0 releases of the google-cloud-sdk package**

Anthropic's TypeScript SDK repository, anthropics/anthropic-sdk-typescript, contains a package called google-cloud-sdk. Two of its releases in October 2026 carried version numbers below 1.0.0, and they shipped six days apart.

Version 0.1.0, dated 2026-10-14, brought one change to the API support and one to the client. On the API side, it added `execution_identity` to Managed Agents agents. On the client side, it added native support for OpenTelemetry tracing.

Three OpenTelemetry terms explain what that client change meant. A span is a record of one operation within a trace. A tracer provider is the object that an application sets up to produce spans. A propagator writes trace context into outgoing requests so that a trace can be followed across services.

The 0.1.0 tracing support relied on what the application had already set up globally. If the app registers a global tracer provider, the SDK creates spans with that provider after the upgrade, and those spans are exported with the rest of the app's traces. Requests also got trace context headers from the global propagator. Both effects apply unless tracing is disabled.

Version 0.2.0 followed on 2026-10-20 and concerned endpoints. With it, the package began using the v1 endpoints and gained the organization endpoint.

| Version | Date | Change |
|---|---|---|
| 0.1.0 | 2026-10-14 | `execution_identity` for Managed Agents agents; native OpenTelemetry tracing |
| 0.2.0 | 2026-10-20 | v1 endpoints; organization endpoint |